An eval runner for a Claude app is the program that feeds test inputs to the app and grades its outputs. It works best when it stays simple and follows the idiom the codebase already uses. In a repo with a `scripts/` directory full of Click CLIs, the runner becomes another Click CLI. Where everything is pytest, it is written as a pytest.